The competitive-analysis skill in Anthropic's anthropics/financial-services repository names key metrics by industry. For SaaS (software as a service) it lists ARR (annual recurring revenue), NRR (net revenue retention), CAC (customer acquisition cost) payback, LTV/CAC (lifetime value over acquisition cost) and Rule of 40. Payments companies are measured on GPV (gross payment volume), take rate, attach rate and transaction margin. For marketplaces the skill gives GMV (gross merchandise value), take rate, buyer/seller ratio and repeat rate.